Diego maintains a data pipeline and asks Claude for short Python helper functions. He wants his evaluation script to flag any answer that is not syntactically valid Python, and his current method is opening each file by hand.

Code-based grading, from the Claude Academy course "Claude with Google Cloud's Vertex AI", covers this with a validator that parses the generated text into an abstract syntax tree, a structured representation of the code, using Python's `ast` module:

```python
import ast

def validate_python(text):
    try:
        ast.parse(text.strip())
        return 10
    except SyntaxError:
        return 0
```

When `ast.parse` accepts the stripped text, the function returns the perfect score of 10. When it raises `SyntaxError`, the code is invalid and the score is 0. Diego uses this for the Valid Syntax criterion and leaves Task Following, meaning whether the function does what was asked, to a model grader.